Ingrid runs infrastructure for a logistics firm whose developers reach Claude through Amazon Bedrock in a European region. She has a Claude apps gateway running from `gateway.yaml` and assumed she could skip any model configuration, since the gateway ships with built-in models.

For her setup, the `models` block is mandatory. This block is an admin-curated model list that the gateway serves at `/v1/models` and uses to translate model IDs for each upstream, meaning each provider where inference goes. In general it is optional, but the Claude apps gateway requires it in three cases: Amazon Bedrock regions outside the US along with AWS GovCloud (US), Amazon Bedrock provisioned-throughput ARNs, and Microsoft Foundry deployment names. Ingrid's region falls in the first case, so she adds a `models` block that maps each model she offers to its ID on her Bedrock upstream.